A data scientist built her own plugin with the scripts she uses for forecasting and keeps it in her personal collection. She is curious whether anyone has pulled a copy of an older version, and she asks her workspace administrator to check.

The administrator can look in the Claude Compliance API activity feed for `claude_plugin_archive_accessed`. This activity records that a version archive of a member-owned plugin, containing that member's own files, was downloaded.

```
GET /v1/compliance/activities?activity_types[]=claude_plugin_archive_accessed
```

Each record carries `owner_user_id`, the member who owns the plugin, and `marketplace_id`, the member's personal marketplace that the plugin belongs to. `plugin_id` identifies the plugin and `plugin_version_id` identifies the version whose archive was downloaded. The administrator keeps the records whose `owner_user_id` is the scientist's, compares `plugin_version_id` with the older version, and reads `actor` to see who made the download.